Thirty days, on a rolling basis, is the minimum period that Anthropic recommends for keeping activity logs when using Claude in Amazon Bedrock. A window of that length or longer helps with looking into potential issues and seeing how usage develops. The logs themselves are emitted to two destinations in AWS: CloudTrail and CloudWatch.